**Handoff note: the turn function of our C# assistant (Claude Opus 5.6, beta compaction)**

You are taking over the code that sends one turn to Claude through the Anthropic C# SDK and stores the reply. Here it is in full, with `messages` as the running conversation:

```csharp
using System.Linq;
using Anthropic.Models.Beta.Messages;

var betaParams = new MessageCreateParams
{
    Model = "claude-opus-5-6",
    MaxTokens = 16000,
    Betas = ["compact-2026-01-12"],
    ContextManagement = new BetaContextManagementConfig
    {
        Edits = [new BetaCompact20260112Edit()],
    },
    Messages = messages,
};
BetaMessage resp = await client.Beta.Messages.Create(betaParams);

messages.Add(new BetaAssistantMessageParam
{
    Content = resp.Content.Select(b => new BetaContentBlockParam(b.Json)).ToList()
});
```

**Leave these as they are**

- Compaction, a beta context-management feature, is requested in two properties of one object. `BetaCompact20260112Edit` goes in `ContextManagement.Edits`, and its flag `compact-2026-01-12` goes in `Betas`. Treat them as a pair when editing.
- The last statement resends every block as JSON inside a `BetaAssistantMessageParam`. This round trip is what keeps thinking blocks and compaction blocks intact. `Select` and `ToList` are the reason for the `System.Linq` import.

**If you extend the display code**

Each element of `resp.Content` is a `BetaContentBlock`, a union of 18 variants that `TryPick*` methods narrow. Seven variants are non-MCP tool results and three are MCP variants. The other eight are `Text`, `Thinking`, `RedactedThinking`, `ToolUse`, `ServerToolUse`, `ContainerUpload`, `Compaction` and `Fallback`.

The display code may choose which variants to render, while the history statement copies all blocks regardless of variant. Do not render or log the `Content` of a `BetaCompactionBlock`, since it can hold secrets.